**Q: Issuer and service account are done. What JSON ties my Azure inference worker's managed identity to that service account and a workspace?**

That is the federation rule in Anthropic's Workload Identity Federation for the Claude API. For v2.0 Microsoft Entra tokens:

```json
{
  "name": "azure-inference-worker",
  "issuer_id": "fdis_...",
  "match": {
    "audience": "<APP_ID>",
    "claims": {
      "oid": "<object ID>",
      "tid": "<TENANT_ID>"
    }
  },
  "target": {
    "type": "service_account",
    "service_account_id": "svac_..."
  },
  "workspace_id": "wrkspc_...",
  "oauth_scope": "workspace:developer",
  "token_lifetime_seconds": 600
}
```

`<APP_ID>` is the audience app registration's client ID and must equal the token's `aud` exactly. The `oid` is the managed identity's object ID, and `tid` is your tenant ID. `target` names the service account. `token_lifetime_seconds` applies to the Anthropic access token that the exchange returns, not to the Entra token.